**"Add to memory" and "Manage edits" on Claude's legacy memory experience**

"Add to memory" is the button that submits text exported from another AI provider in Claude's memory import flow. On the legacy memory experience, the older version of memory from chats, Claude then extracts key information from the pasted text and saves it as individual memory edits. Clicking "Manage edits" lets the user review them. Because imports are experimental, Claude may not always incorporate everything, and Enterprise plans on legacy memory can't import at present.